For an article on workplace honesty, a journalist needs a figure for how often people admit that AI helped with their work. He searches Anthropic's AI Fluency Index (February 2026) and finds nothing.

The number is absent by design. The study uses the 4D AI Fluency Framework, which defines 24 behaviors of safe and effective human-AI collaboration, and it assessed only the 11 that are directly observable in Claude.ai conversations, such as iterating, clarifying goals and checking facts. The other 13 happen outside the chat interface. They include being honest about AI's role in work and considering the consequences of sharing AI-generated output. All behaviors related to responsible and ethical use of AI outputs occur outside those conversations and were not captured. The journalist can cite the index on in-conversation habits only; Anthropic said it planned qualitative methods for the rest.